# Glossary: Terms on the Claude Opus 4.5 Specification Sheet

**Context window.** The token capacity of a model. Claude Opus 4.5 has 200K tokens, which corresponds to roughly 150k words.

**Max output.** The output limit on the synchronous Messages API, which is 64K tokens for Claude Opus 4.5.

**Input → output.** The kinds of content that go in and come out. Claude Opus 4.5 accepts text and images, and it answers in text alone.

**Tokenizer.** The scheme that divides text into tokens. The current one arrived with Claude Opus 4.7 and packs about 555k words, or 2.5M Unicode characters, into 1M tokens. Earlier models, Claude Opus 4.5 among them, fit around 750k words into the same 1M tokens, so a words-per-token estimate from one side of that line does not carry to the other.

**Extended thinking.** The manual mode found on earlier models, in which the developer sets `budget_tokens`. Claude Opus 4.5 thinks in this mode.

**Adaptive thinking.** A mode in which the model itself decides how much to think, steered by effort. On Claude Opus 5.6, the recommended replacement for the deprecated Claude Opus 4.5, it is always on.

**Default effort.** The value of the effort parameter on the Claude API when a request does not set it: `high` for Claude Opus 4.5 and `medium` for Claude Opus 5.6.

**Reliable knowledge cutoff.** The date through which a model's knowledge is most extensive and reliable. For Claude Opus 4.5 it is May 2025.

**Training data cutoff.** A separate and later date for Claude Opus 4.5, August 2025. Both cutoffs precede the model's release on November 24, 2025.